**Built-in tool results missing from my Bedrock session log**

*My parser only looks for `agent.tool_result`, since I assumed that's where built-in tool output always lands. Can results show up elsewhere when I list Managed Agents session events on Amazon Bedrock?*

Yes, and that assumption is the bug. With the beta List Events endpoint on Amazon Bedrock (`GET /anthropic/v1/sessions/{session_id}/events`), the result of a built-in tool call can be recorded as an `agent.tool_result` event or as a `user.tool_result` event. Your client has to handle both types. The same goes for filtering: if you narrow the request with the `types[]` query parameter in order to collect built-in tool results, name both `user.tool_result` and `agent.tool_result`, or you can miss some of them.